**Q: I watch my token usage closely. Does Claude Code tell me how much context a plugin eats, and whether it's been updated recently?**

It can, for plugins in Anthropic's official marketplace. Their details pane can show **Last updated** along with **Context cost**, which consists of two token estimates:

- **Every turn** is the amount that the plugin adds to each message you send.
- **When invoked** is the amount that the plugin's skills and agents add once Claude loads them.

To see these estimates, run `/plugin` in a Claude Code terminal session, go to the **Marketplaces** tab, and open the plugin from there. Both numbers are estimates, and both rows apply to official-marketplace plugins such as `commit-commands`.